**Finding one overview of Claude Tag across the organization**

The founder of a small design studio has been clicking through Slack channels one by one to work out what Claude Tag has been set up to do. As an Owner of the studio's Claude organization, he can use the **Activity** page instead, which opens for Owners.

Two routes lead there. He can go directly to `claude.ai/admin-settings/claude-tag/audit`, or select **Claude Tag** in the admin settings sidebar and then **Activity** under it.

The page has three tabs:

- **Scheduled work** lists the routines set up in channels across the organization.
- **Memory** shows the memory files with what Claude has saved for each workspace or channel.
- **Network events** offers a best-effort hourly JSON export of the outbound requests Claude made through Agent Proxy.

He should not expect a per-action log of every task and who asked for it, since none exists.